**Financial Modeling Suite: the advanced custom skill example**

The Financial Modeling Suite is the third and most advanced example in the Claude Cookbook notebook "Building custom Skills for Claude", published October 15, 2025. A custom skill is an expertise package that a developer creates to teach Claude an organization's workflows and domain knowledge. This one is aimed at valuation and risk analysis. Its role in the notebook is to demonstrate that a custom skill can span several files and carry complex calculations, going further than the two earlier examples, a financial ratio calculator and a set of company brand guidelines.